Rafael defined a single enum of roles in his provisioning service and used it both to build invitation requests and to parse the responses. A reviewer asks whether the response can hold a value his enum lacks.

It can. The Claude API's beta Create Invite endpoint, `POST /v1/organizations/invites`, accepts five values for its `role` input: `billing`, `claude_code_user`, `developer`, `managed` and `user`, with the allowed subset depending on the organization type. The `role` field on the returned `BetaOrganizationInvite`, however, has the type `BetaOrganizationRole`, which covers nine values: `admin`, `billing`, `claude_code_user`, `developer`, `managed`, `membership_admin`, `owner`, `primary_owner` and `user`. Rafael should keep the five-value list for requests and give his response parser a second enum holding all nine.